**Q: If programmatic access handles certificates "automatically" for an MCP tunnel, I take it Anthropic holds the private key and renews everything for me?**

Neither assumption holds. With programmatic access for MCP tunnels on Claude Platform (research preview), the automation runs in your own tunnel stack, inside your network. The stack fetches the tunnel token through the Tunnels API and generates both the CA and the server certificate locally. Only the CA's public certificate is registered with Anthropic, and the private key never leaves your environment.

Two duties therefore stay with you even in this mode. You must secure the private keys, and you must renew the server certificate before it expires.